Months ago, Tomasz wrote a small script that Claude Code runs for him automatically. Through a copy-and-paste slip, the script prints the same refusal every time it runs, whatever Claude is doing. It never seemed to matter until he updated, and then calls that used to go through were stopped.

The script is a hook, and the output it always prints contains this field:

```
"decision": "block"
```

Claude Code 2.1.326 (November 16, 2026) changed a hook's `"decision": "block"` to hold in more cases. The release warned that a hook that always prints one may start blocking calls. Tomasz should edit his hook so that it prints the block decision only for the calls he really wants stopped. Running `claude --version` shows whether his installed version includes the change.